While drafting next season's budget, the developer of a crop-planning app for Midwestern farms gets a question from a cofounder: can they choose to have the model run only in the United States, and what would that cost?

Data residency controls on the Claude API answer both parts. Anthropic introduced them on February 5, 2026. They let a developer specify where model inference runs by setting the `inference_geo` parameter.

US-only inference was available at 1.1x pricing for models released after February 1, 2026. Claude Opus 4.6, launched on February 5, 2026, and Claude Sonnet 4.6, launched on February 17, 2026, both fall after that cutoff. For the budget, work that would otherwise cost $100 on such a model would cost $110 with US-only inference.